**Q: My coworker says our company can already use self-hosted Claude Managed Agents. Do I still need to file my own request?**

That depends on whether you belong to the Claude Console organization that has the access. If you do, sign in to the Claude Console at https://platform.claude.com and switch to that organization. Being signed in is only half of it, so check which organization is selected.

If you aren't a member of an organization with access, the route is your Anthropic account team: they handle requests for self-hosted Claude Managed Agents. You need that access before using its features, including workload authorization grants (beta), which let the self-hosted server get an OAuth access token for each agent.